Responsive design mode in browser dev tools is where developers debug a broken layout, as Anthropic's article "Build responsive web layouts" (October 10, 2025) describes. They drag the viewport width to find the exact pixel where things go wrong, then inspect elements, examine computed styles and trace how parent container constraints affect child elements. An overflow might not come from one CSS rule but from parent widths, child padding and font-size calculations acting together. Every fix has to be re-tested across multiple viewport widths.